**Failover in the Claude apps gateway**

Failover moves a request to the next entry in the Claude apps gateway's `upstreams` list. It triggers on `5xx`, `429`, `401`, `403`, `404` (gateway v2.1.198 or later), or timeout. Other `4xx` errors are attributable to the request and don't trigger it. Two exceptions apply:

* A `429` from an upstream with `forward_user_identity: true`, when the request carried the developer's email.
* An Amazon Bedrock `403` (gateway v2.1.348 or later) to a request carrying a user profile ID, for a reason other than the gateway's AWS credentials or Bedrock IAM permissions. Check whether Anthropic restricted or banned that user profile.